**Background sessions after a machine restart in Claude Code agent view**

A background session is a full Claude Code conversation that keeps running without a terminal attached. Agent view, a research preview opened with `claude agents`, lists these sessions as rows. Because the sessions run on your machine, shutting it down or restarting it stops every one that was running. Run `claude agents` in your shell once the machine is back on to see them again.

The state a row shows depends on what the session was doing at shutdown. Two situations produce `Needs input`. In the first, Claude had ended its turn in the background and was waiting for you to answer, fix, or retry something. In the second, you had attached (entered the full conversation) after such a turn, typed your answer, and Claude was still working on that answer.

Every other running session is sorted by how long ago it last made progress, with 48 hours as the dividing line:

| Last progress | Row shows | Way back in |
| :- | :- | :- |
| Within 48 hours | Failed | Attach or reply, and the session restarts from its saved conversation |
| More than 48 hours ago | Stopped, with `ended while the background service was off` | Press `Enter` on the row, then `Enter` again when the footer offers to `resume this session`; or reply; or run `claude attach <id>` |

For a failed row, restarting the session and continuing its work are separate things. Attaching restores the conversation, and a reply asking Claude to continue picks the interrupted work back up. The stopped state is what you meet after, for example, the machine was off for days.